Hooking an MCP (Model Context Protocol) server up to a complete application merely to check its basic behavior is a step that Python developers can skip. Testing the server on its own in a browser speeds up development and makes it more dependable, and that ability turns essential as servers gain complexity. The Python MCP SDK provides it through the MCP Inspector.